# Comparison: AI-Assisted and Manual Agent Creation in plugin-dev

The agent-development skill in the plugin-dev toolkit, kept in the GitHub repository anthropics/claude-plugins-official, describes a nine-step workflow for adding an agent to a Claude Code plugin. An agent is an autonomous subprocess defined in a Markdown file with YAML frontmatter. The first step is to define the agent's purpose and triggering conditions, and the second is a choice between two creation methods.

| | AI-assisted generation | Manual creation |
|---|---|---|
| How it works | A prompt returns JSON with `identifier`, `whenToUse` and `systemPrompt`, which is then converted to the agent file format | The author chooses an identifier, description, model, color and any tool restrictions, and writes the system prompt |
| Dedicated template in `examples/` | `agent-creation-prompt.md` | None is named for this method |

The `examples/` directory holds two working files. The first, `agent-creation-prompt.md`, is the template for AI-assisted generation. The second, `complete-agent-examples.md`, collects full agent examples covering different use cases.

Whichever method is chosen, the workflow lists the same remaining steps. Steps three to six produce the file: the author creates `agents/agent-name.md`, writes frontmatter with all required fields, writes the system prompt according to best practices, and then names the trigger scenarios in the description and details them in the body.

The final three steps check and record the agent. The seventh runs validation with `scripts/validate-agent.sh`. The eighth tests triggering, and the skill specifies real scenarios for that test. The ninth adds documentation of the agent to the plugin's README.